Ravio is a listing in the Claude marketplace, found at claude.com/marketplace/plugins/ravio-mcp and presented with the tagline "Compensation data you can trust, directly in Claude". The integration it offers is called the Ravio MCP, and its job is to connect Claude to Ravio's compensation data. The listing carries an "Add to Claude" link and names the tools that the Ravio MCP makes available.